Compacting a Claude conversation on the client rewrites earlier turns, and on preserved-thinking models such as Claude Fable 5.1 that drops the reasoning after the edit or fails the request. The preserved-thinking check, which validates replayed `thinking` blocks against prior content, does honour server-side compaction and context-management shapes. One of those is compaction triggered on demand, a beta feature of the Claude API that uses the name `compact-2026-09-04`.